"Setup SCIM" (shown as "Manage SCIM" in some cases) is the button next to SCIM directory sync in the User provisioning section of Claude or Claude Console settings. It starts the connection between the Identity Provider (IdP) and Anthropic, which must exist before SCIM is enabled. After clicking it, the admin follows the WorkOS setup guide and copies values from WorkOS into the IdP's Anthropic application. Organizations using Invite only or Just-in-time (JIT) provisioning skip this step.